A university department rolled out Claude through Okta, and its administrator, Kwame, has heard from two lecturers who can't reach their seats. He needs to decide whether to rework the whole configuration or look at those two accounts.

When diagnosing an Okta SSO/SCIM email mismatch, where SCIM provisioning and single sign-on (SSO) send Claude different emails, scope points to the fix. The scenario applies to Enterprise plans and Console organizations using SCIM provisioning.

If most or all provisioned people are affected, the problem is systemic, and the fix is in the identity provider's SCIM attribute mapping. If only one or two people are affected, the issue is specific to their accounts. With two lecturers reporting, Kwame goes to Directory → People → [User] → Profile in Okta for each and compares the Login and Email field values. Differences between those fields produce mapping mismatches.